**Why did MCP need a proposal just to define community groups?**

*I'm curious about the backstory. What was SEP-1302 fixing?*

The Model Context Protocol community had organized itself into disparate systems. The Steering group had long run a handful of groups through Discord channels such as security, auth and agents. Separately, the "CWG Discord" had a semi-formal process for grassroots initiatives such as hosting, UI, tool-interfaces and search-tools. Once SEP-994 resulted in the Discord communities merging, SEP-1302 (created 2025-08-05, now a Final historical record) set three aims: merge the existing initiatives into one unified approach, standardize how groups are created and eventually retired, and properly separate interest groups, which brainstorm possible problems, from working groups, which push specific solutions forward.